**Q: For our model inventory I need both cutoff dates for Claude Mythos 5. I figured training data always runs later than the "reliable" date?**

On Claude Mythos 5 the two are identical: the training data cutoff is January 2026, and the reliable knowledge cutoff is January 2026 as well. Enter the same month in both columns.

The reliable knowledge cutoff is the date through which a model's knowledge is most extensive and reliable. Neither cutoff is the release date, which for Claude Mythos 5 was June 9, 2026, several months after both. For comparison, the reliable knowledge cutoff is June 2026 on Claude Fable 5.2 and October 2026 on Claude Opus 5.6.